How to review your organization's controls in Claude Enterprise's Security Center

Security Center is the Claude Enterprise page that shows where an organization's security settings stand. These steps cover opening it and working through what it reports.

1. Confirm that you have access. Three kinds of people can open Security Center: Owners, the Primary Owner, and members whose custom role includes Security posture access.

2. Check whether your organization is HIPAA-ready. Security Center is off by default for HIPAA-ready organizations.

3. Open Claude on the web and go to Organization settings > Security posture. The menu entry is named Security posture, the same words used for the access that a custom role must include.

4. Read each control's current value. Every control shows one.

5. Look for a recommended value. Security Center supplies one where a single configuration is clearly better, so you can set the current value against it. Controls without a clearly better configuration carry no such recommendation.

6. Turn to any control that fails. For a failed control, Security Center shows why that control matters and where to change it. Use the explanation to understand the setting, then go to the location it names to make the change.